**Re-consent for Microsoft 365 write tools in Claude**

Re-consent is the first step in enabling write tools, the Microsoft 365 connector features that let Claude send email, update files, and message in Teams. These tools rely on additional Microsoft Graph scopes. If a tenant consented before write tools or the Teams write tools launched, a Microsoft Entra Global Administrator must review and approve the updated permission set in the tenant's Enterprise Applications consent flow before write tools activate. The second step is enabling write tools for the Claude organization.